# How to Manage Domains You Already Own with MuuMuu Domain

GMO Pepabo's MuuMuu Domain plugin connects to the Muumuu Domain registration service over a remote MCP server. GMO Pepabo says that this server allows secure integration with external AI applications, so that tasks previously handled in the management screen can be completed within an AI workflow. For domains that you already hold, you ask for what you need in conversation.

1. **Take stock.** Ask for the domains you own. The plugin can show them with their expiration dates, and it can give the details of an individual domain.
2. **Set renewal.** After looking at the dates, ask to turn auto-renewal on or off for a domain.
3. **Check the nameservers.** Ask to view a domain's nameservers, and ask for an update if they need to change.
4. **Work on DNS records.** Ask to see the existing records, then create, update or delete records as required.

Five tools cover owned domains and their nameservers:

- `list-me-domains`
- `get-me-domain`
- `update-me-domain`
- `get-me-domain-nameservers`
- `update-me-domain-nameservers`

Another five cover DNS records. Two of them list records, `list-me-dns-records` and `list-me-dns-records-by-fqdn`, and three change them: `create-me-dns-record`, `update-me-dns-record` and `delete-me-dns-record`.

As an illustration, someone who wants to replace an outdated DNS record could first ask to see the records on the domain, then ask for the old record to be updated, or ask for it to be deleted and a new one created.